Which key made this plugin? A Claude Enterprise administrator can answer from the plugin object itself, fetched with `GET /v1/organizations/plugins/{plugin_id}`. Plugins and versions that a key creates through the Plugins API carry that key's `api_actor` and `apikey_` ID, matching the attribution on the Compliance API Activity Feed. A plugin with no recorded creator shows `null` instead. The field to read is `created_by`.